**Does delaying a result change the injection risk?**

Yes. Every tool that Claude calls can be a route for prompt injection, meaning planted text that tries to redirect Claude. When the true outcome of a call shows up far down the conversation, though, an attacker has a better chance of dressing up fake text as that outcome. Delayed outcomes are how async tools work on the Claude Messages API, so applications that send late results carry this added risk.